**Reaching a `localhost` collector or development IdP from the gateway**

A sidecar OTLP collector on `localhost` or a local-development identity provider (IdP) sits at a loopback address, which Claude apps gateway blocks by default. For a collector, the preferred fix is an internal address of its own. When loopback can't be avoided, add this to the gateway's environment:

```
CLAUDE_GATEWAY_ALLOW_LOOPBACK=1
```

The effect is wider than one URL: all operator-configured URLs get the relaxed loopback rule. The gateway also drops its boot-time warning about whether the pod can reach the cloud metadata endpoint.